Jonah mentors junior developers who use Claude Code in both the terminal and VS Code. He wants to decide for himself how often they are asked to rate a session, perhaps one time in twenty.

The prompt he means is the session quality survey, and the `feedbackSurveyRate` setting controls it. Its value is a probability between `0` and `1` that the survey appears when a session is eligible for it. One in twenty looks like this:

```json
{
  "feedbackSurveyRate": 0.05
}
```

A value of `0` keeps the survey from appearing at all. The key can go in any settings file, whether user, project, local or managed, so Jonah could place it in the project's `.claude/settings.json`. The survey in the VS Code extension follows the same rate, so one setting covers both tools.